**Two tool definitions, one cautious and one eager, swapped when orchestration mode flips? That's my plan.**

You need only one. Anthropic's orchestration mode example for the Claude API keeps a single Workflow tool (the tool that runs subtasks as parallel agents) and writes both rules into its description. The opt-in rule governs normal use. Standing consent, the permission to author and run a workflow for every substantive task without asking first, applies only while the mode is on. A system message decides which rule is in force, and switching off takes this notice:

```python
MODE_EXIT = (
    "Orchestration mode is off. The Workflow tool's standard opt-in rule applies again."
)
```

Once it is sent, per-request opt-in is back. This needs a model and platform that support mid-conversation system messages.